Protecting AI agents as well as people is the direction in which one social engineering defense platform is expanding. As it grows, the self-healing approach first applied to email, where detection learns from real-world threats with Claude's help, is being built into the company's other products. Anthropic's case study reports this about Doppel, describing it as work in progress.